**A well-scoped Claude skill: three qualities**

A well-scoped Claude skill (written instructions that Claude opens when a job matches) has three qualities, according to Claude Academy's AI Fluency for Scientists (beta) course:

- **Useful.** It does something you need, and need often.
- **A good use of what AI can do.** It plays to the AI's strengths, such as reading, sorting, reshaping and drafting.
- **Verifiable.** You can check whether the result is right.

The course calls scoping a skill "a bit of an art."